Two people share a coding school's social accounts. Lena wants videos made and posted with no fuss, while Omar insists on approving the opening picture first. Their developer fears this means building two separate systems.

One Claude agent with reasonably abstract tools can serve both. Claude Academy's course on Claude with Google Cloud's Vertex AI describes a video agent whose tools are `bash` (with FFMPEG for video processing), `generate_image`, `text_to_speech` and `post_media`. When Lena asks, "Create and post a video on Python programming," the agent handles everything automatically. When Omar says, "I want you to make a video on Python, but first I want to pick out an initial image for the video," the agent can generate a sample image, show it to him for approval and proceed with video creation once he confirms. Both styles emerge from the tools' level of abstraction.